It is late, and the two columns in Gordon's record of this week's pay at his auto repair shop are a few dollars apart. He asks Claude to park the difference somewhere so that he can go home.

The payroll-prep skill in Anthropic's small-business plugin rules this out in its Books Sync reference. A payroll journal entry must balance, with total debits equal to total credits. If it doesn't, something is wrong in the figures it was built from. The skill tells Claude to say so and stop rather than plug the difference to a suspense account, which is the kind of parking place Gordon has in mind.

The stated reason is that "A forced balance hides the error permanently." Under the skill, Claude tells Gordon that the entry is out of balance and does not force it through.